The `efs-2026-10-01` beta is passed in `betas` when a Python Admin API call detaches a customer-owned bucket in Enterprise Frontier Safeguards (EFS, in beta). The update below changes `safeguards_storage` and enables Anthropic Human Review, then prints the resulting type if both values are present. It leaves `transcripts_storage` alone, so add that field whenever it names the bucket too.

```python
client = anthropic.Anthropic()

workspace = client.beta.organization.workspaces.update(
    "wrkspc_01AbCdEfGhJkLmNpQrStUvWx",
    inference_data_privacy={
        "safeguards_storage": {"type": "internal"},
        "human_review": {"type": "enabled"},
    },
    betas=["efs-2026-10-01"],
)

privacy = workspace.inference_data_privacy
if privacy and privacy.safeguards_storage:
    print(f"safeguards_storage: {privacy.safeguards_storage.type}")
```